**Q: On my Mac, Claude Code's computer use won't press Control+Space. Bug?**

No, it is a deliberate change. Claude Code 2.1.323 changed computer use on macOS to refuse key chords (keys held down together) that hold Space with Control or with Option. Control+Space matches that rule, and so does Option+Space. The same change made computer use refuse more system shortcuts that need your grant. Both parts are specific to macOS, so a refusal of either chord on 2.1.323 is the expected result.